# Runbook entry: a spike in `max_uses_exceeded`

**Applies to.** Agents on the Claude Messages API that use the advisor tool (beta, header `advisor-tool-2026-03-01`) with `max_uses` set. In this feature an executor model performs the task and calls an advisor model for guidance. Managed Agents has no `max_uses` option.

**What the alert matched.**

```json
{
  "type": "advisor_tool_result",
  "tool_use_id": "srvtoolu_abc123",
  "content": {
    "type": "advisor_tool_result_error",
    "error_code": "max_uses_exceeded"
  }
}
```

**Impact.** The request did not fail. After the cap is reached, each additional advisor call in the turn gets this error, and the executor proceeds with no more advice.

**Step 1: read the right parameter.** Find `max_uses` on the tool definition. It limits the number of calls and has no limit by default. Raising `max_tokens` won't clear this alert, because that setting bounds the output of a single call.

**Step 2: count across the turn.** The error can appear on the first advisor call of a request. A turn may span several requests, and earlier calls still count when a request resumes after `pause_turn` or when its last message consists only of `tool_result` blocks. Add up the advisor calls from all such requests.

**Step 3: check for resumption tokens.** Jobs that use Resumable Messages (beta) and resume a turn with a resumption token are counted per request. Their turns can total more than `max_uses` calls, so compare them separately from other jobs.

**Step 4: decide.** If the cap reflects an intended limit, close the alert. If tasks need more guidance per turn, increase `max_uses`.